**Reading structured outputs after `client.messages.create()` in Python**

`client.messages.create()` in Anthropic's Python SDK accepts a raw JSON schema through `output_config` for structured outputs, which make Claude's response follow that schema. The conforming JSON arrives as a string in the response's text content block. Select the block whose `type` is `"text"`, then decode it with `json.loads()`.

```python
import json
import anthropic

client = anthropic.Anthropic()

response = client.messages.create(
    model="claude-opus-5-6",
    max_tokens=1024,
    messages=[{"role": "user", "content": "Extract the order ID: order A-77 shipped today."}],
    output_config={
        "format": {
            "type": "json_schema",
            "schema": {
                "type": "object",
                "properties": {"order_id": {"type": "string"}},
                "required": ["order_id"],
                "additionalProperties": False,
            },
        }
    },
)
text = next(block.text for block in response.content if block.type == "text")
order = json.loads(text)
```